Tomás manages operations at a marketing agency and handles its software subscriptions. He has heard that Claude's links to apps like Canva and Asana can be authorized for staff centrally, and he has two questions: which kind of account includes this, and who at the agency would run it?

The feature is enterprise-managed authorization for MCP connectors. Anthropic's Claude changelog lists it under the Claude product, for two account types: Team and Enterprise. The department it names is "IT and admins."

That audience follows from how the feature works. Admins provision the connectors through the organization's identity provider, starting with Okta, and IT controls access in that system. Tomás therefore confirms that the agency has a Team or Enterprise account and passes the project to the colleague who administers Okta. Canva and Asana are both supported.